**How long the SDK waits for a spare Claude Code process**

Sixty seconds, written as `60000` milliseconds, is the default time the TypeScript Agent SDK allows a spare Claude Code process (one not yet bound to a session) to initialize. A spare that finishes in time is delivered as a `SpareProcess` that can be claimed, and one that doesn't causes a rejection with a timeout error. To change the wait, pass `initializeTimeoutMs` alongside the optional `options` object to `prewarm()`, which is alpha and requires v0.3.282 or later.

```typescript
import { prewarm } from "@anthropic-ai/claude-agent-sdk";

const spare = await prewarm({
  options: { maxTurns: 3 },
  initializeTimeoutMs: 30000,
});
```